A solar-panel installer builds its quoting agent on Amazon Bedrock. The design calls for a roof-measurement helper, a pricing helper, and a second model that the lead consults on tricky quotes. The developer has a sample configuration from a colleague who works outside Bedrock.

Only part of the design carries over. For Claude Managed Agents on Amazon Bedrock, the `multiagent` field takes a single type, `coordinator`, and advisor models (models an agent consults mid-turn) are not available. The two helpers fit:

```json
{"type": "coordinator", "agents": ["agent_abc123", "agent_def456"]}
```

With this block the lead delegates only to the agents it lists, and it cannot start workflow runs, the background jobs of many agents. The colleague's `multiagent_20261001` sample, with its `subagents`, `advisor` and `workflows` members, does not apply on Bedrock, so the consulting model comes out of the design.